**Hyphens for the header, an underscore for the type**

Copying one dated string into two places is an easy mistake when letting a Claude model consult a stronger one through the Messages API. Opting in to the beta takes a hyphenated value, and the tool definition takes a compact one. In the Python SDK, the two arguments look like this:

```python
betas=["advisor-tool-2026-03-01"],
tools=[{"type": "advisor_20260301", "name": "advisor", "model": "claude-opus-5-6"}],
```

The first line sends the beta header, required as long as the feature stays in beta. The second declares the advisor tool, whose name is `advisor`.